Base44, according to its Claude Marketplace listing, is used by sales, HR, finance, operations and other teams in big organizations. These teams use the app-building platform to create and ship custom internal tools on their own. The listing says the tools come with four parts included: frontend, backend, database and integrations.